Volunteers at a community garden use a shared app to log chores, and the form makes them pick a date and an hour from dropdown menus. Mei, who looks after the app, would rather let them type "remind me in a week" after planting seedlings.

Claude can handle that phrasing through the Claude API once it has three custom tools, which are capabilities the developer builds for it. The reminder project in Claude Academy's "Building with the Claude API" course defines them as get the current date time, add duration to date time, and set a reminder. Claude combines them to calculate the exact time and set the reminder. For Mei's example, the first tool supplies the precise present moment, the second adds one week to it, and the third sets the reminder in the system. The volunteers only write the sentence.